Completeness heads the list of key assertions for both accounts payable and accrued liabilities, and accuracy appears for both as well. The two differ in the remaining item: existence for accounts payable, valuation for accrued liabilities. Each account type therefore has three key assertions for SOX 404 purposes. The assignment is made by the `audit-support` skill in the finance plugin of Anthropic's `knowledge-work-plugins` repository.